**Knowing whether a Zoom Windows app is really authenticated**

Whether authentication worked is something a Zoom Windows Meeting SDK app learns from the `onAuthenticationReturn` callback, which it must wait for. In the example from the Zoom plugin in Anthropic's `knowledge-work-plugins` repository, the flag `g_authenticated` becomes `true` only inside that callback, on `AUTHRET_SUCCESS`, so `main` waits after submitting the token. The earlier `SDKERR_SUCCESS` confirms merely that the call went through, and the call in question is `SDKAuth`, made inside `AuthenticateSDK`.

```cpp
if (!AuthenticateSDK(jwt_token)) {
    return 1;
}
if (!WaitForAuthentication()) {
    return 1;
}
```